The `zoom-meeting-sdk-electron` skill, included in the partner-built Zoom plugin in Anthropic's knowledge-work-plugins repository, warns about security in Electron apps that embed the Zoom Meeting SDK. Its core notes state: "Raw data and IPC patterns require explicit security hardening in production." IPC stands for inter-process communication. Raw data integration is one of the topics the skill covers, with an example at `examples/raw-data-pattern.md`.